**Using MCP servers already configured in VS Code with Claude**

Having a Model Context Protocol (MCP) server set up for VS Code leaves one step before Claude can work with it in the Claude Code extension. Whether the definition is in your VS Code profile's `mcp.json` file or in `.vscode/mcp.json`, you also need to add the server on the Claude side. Do that through **Add server** in the dialog opened by typing `/mcp`, then confirm in a new conversation that it shows **Connected**.